**Q: We run overnight jobs through the Claude API, and nobody is waiting on the responses. Is there a cheaper route for work like that?**

Use the Batch API, which defers non-interactive workloads to an asynchronous queue. It is step 6 in the checklist of the Claude Cookbook guide "Cost Optimization on the Claude API." The guide's Python notebook, working from a price snapshot dated August 9, 2026, computes batch cost at 0.5 times the standard cost. Its `usage_cost()` helper, which converts token counts to dollars, takes a `batch` flag and ends with this line:

```python
return cost * (0.5 if batch else 1.0)
```

Here `cost` is the standard dollar total. The notebook's prices are hardcoded and subject to change. The lever fits only workloads that don't need an interactive reply.